`costBasis` is a field on each entry of the Claude Agent SDK's `modelUsage` map, the per-model breakdown of tokens and estimated cost on a result message. It names the price table that priced that model's latest request. The value is `list` when list price applied, `managed` when a `modelPricing` table applied, and `unknown` when neither matched the model ID. Claude Code v2.1.246 or later is required for the field.